**Review Checklist for a Claude Cowork Deliverable**

When Claude Cowork finishes a task, the thing to review is the file, since the finished deliverable is the artifact rather than the chat. Claude makes its changes to files on your computer. You can preview the result inside the app, or go to your folder and open it there.

Read it the way you would read a draft from a colleague you trust but do not yet fully know. These three checks matter most during your first few tasks.

- [ ] **It meets the actual objective.** Compare the file with what you asked for, and look for a result that is subtly different from the request.
- [ ] **Its facts are accurate.** Where the file cites facts or figures, confirm them against the material they came from. Begin by asking Claude to identify the documents it pulled from, then open those documents and check the numbers yourself.
- [ ] **Nothing sounds made up.** Treat any specific date, name or quote that you cannot trace back to an input as a warning flag.

After the checks, decide how to respond.

- **Mostly right:** list the changes you want and let Claude edit. Claude keeps the conversation in memory, so it revises faster than it would regenerate the file from the beginning.
- **Wrong in a fundamental way:** the prompt was missing a piece of context the work depended on. Point Claude to that context and ask it to adjust the draft.